**Do I need to add a thinking config to get reasoning from Claude Opus 5 in Go, the way I had to with Opus 4.7?**

Not anymore. Claude Opus 5 has thinking on by default, so an `anthropic.MessageNewParams` with `Thinking` left unset runs adaptive thinking, the mode in which Claude decides when and how much to reason. Sending the adaptive union explicitly is equivalent.

Opus 4.7 and Opus 4.8 behaved the other way: leaving `Thinking` unset meant no thinking. Code moved from those models to Claude Opus 5 will therefore start thinking without any other change.

One reason to still send the union through the Anthropic Go SDK is to see the thinking text, which Claude Opus 5 omits by default:

```go
adaptive := anthropic.ThinkingConfigAdaptiveParam{Display: anthropic.ThinkingConfigAdaptiveDisplaySummarized}

// inside anthropic.MessageNewParams:
Thinking: anthropic.ThinkingConfigParamUnion{OfAdaptive: &adaptive},
```